# Design note: computer use as the last resort in Claude Desktop

In the **Code** tab of Claude Desktop, computer use gives Claude direct operation of your machine: launching apps and controlling the screen. It exists for work with no better route, such as a desktop program that has no CLI or a process reachable only through a GUI.

**Ordering.** Nothing Claude can use reaches more apps, and nothing is slower, so Claude tries the most precise tool first. A connector handles a service when you have one. Shell commands go to Bash. Browser work goes to the Browser pane or Claude in Chrome if either is available, and running or testing iOS apps goes to the iOS Simulator pane. Screen control covers what remains, including hardware control panels, native apps and proprietary tools that offer no API.

**Reinforcement.** Per-app access tiers, which set the level of control Claude gets over an app, back up that order. Even with computer use active, a browser is capped at view-only, and a terminal or IDE at click-only.

**Trust boundary.** Computer use differs from the sandboxed Bash tool because it acts on your real desktop, with access to anything you approve. Claude checks every action and flags possible prompt injection in on-screen content, yet the boundary is not the same as the sandbox's.

**Working alongside it.** On macOS 15 or later, and on Windows with a Pro, Max or Ultra plan, computer use can run in the background while you continue your own work. Background operation takes place in apps you have approved.